A wrong base branch and a clone with incomplete history are the two things to check when Claude Code finds no commit shared by your branch and its base during an ultrareview. For the first, name the branch that is really your base by running `/code-review ultra <branch>`. For the second, run `git fetch --unshallow origin` and start the review again. These steps are the recovery for the refusal that begins `Could not find merge-base`.